The `prefix_diff.py` line `messages[i..j] replaced by 1 message(s)` shows a client-side summary standing in for older turns of a Claude API conversation, with the recent turns unchanged. Preserved thinking fails there because the history ahead of the remaining `thinking` blocks was edited. Switch to simple compaction, which replays nothing older than the summary, or to on-demand compaction under the `compact-2026-09-04` beta. Sending `drop_block` from the compaction onward or a recorded strip of that thinking also works, outside a tool round. This break is `compaction_summary`, kind `blocks_replaced`.